**Q: Does a Plugin version need a totally clean content scan before I can serve it? Mine came back with a warning.**

A warning does not block it. In a Claude Enterprise organization with content scanning enabled, Update Plugin (`POST /v1/organizations/plugins/{plugin_id}`) accepts a version whose `content_scan.assessment` is `warn`. The Plugins API refuses the version with HTTP 400 and `error_code` `scan_failed` in these cases:

- `content_scan.status` is `errored`
- `content_scan.assessment` is `fail`
- `content_scan.assessment` is `unknown`

Note that `unknown` counts as a refusal. A scan result like this one passes:

```json
"content_scan": {
  "assessment": "warn",
  "reason": "credential_exposure",
  "status": "completed"
}
```